Immutable agent versions give Claude Managed Agents developers two safeguards. First, updating an agent with `POST /v1/agents/{id}` does not break sessions that are already running on the old version. Second, a system prompt that regresses can be sidestepped by pinning new sessions to the prior version during debugging. If version 9 is the bad one, this Python SDK call starts a session on version 8:

```python
session = client.beta.sessions.create(
    agent={"type": "agent", "id": agent.id, "version": 8},
    environment_id=environment_id,
)
```